**Client tool: what the term means for a Claude API response**

A client tool, in the Claude API, is a tool that the developer's application executes. When Claude calls one, the response ends with `stop_reason` equal to `tool_use` and lists the calls as `tool_use` content blocks. Nothing has run at that point: the application has to execute each tool and send the outcome back in `tool_result` blocks, errors included. A server tool leads to a differently shaped response, because Claude runs it internally and works its results into the reply.